`AwsLambdaReceiver`, the receiver that a product-specific Rivet client uses when deployed on AWS Lambda, comes with two risks according to the rivet-sdk skill in the partner-built Zoom plugin (anthropics/knowledge-work-plugins). The first is expecting User OAuth with an unsupported receiver flow. The second is a secret token mismatch across Lambda environments. Both belong to the skill's AWS Lambda event receiver deployment scenario.